**What cleanup do Claude Code CLI users need at the end of the move?**

*Our developers now run the Claude Code CLI against our cloud provider. What's left to tidy up as we wind down Claude Enterprise?*

Two things. First, narrow `allowedProviders` in your Claude Code managed settings to the new provider. There is one exception: don't narrow it on computers where users stay signed in to claude.ai in Claude Desktop.

Second, retire the server-managed settings that your CLI users depended on under Claude Enterprise. The managed settings you deployed during setup, with the provider variables, pinned models, and model limits, are what configure CLI users on the cloud provider.